# Decision guide: where to block an interactive connector's tools in Claude

Interactive tools are the tools that open a connector's own app inside a Claude conversation. Setting them to **Blocked** keeps the app away. The right place to do this depends on who should be affected and which Claude app you have open.

**Only you, on claude.ai or the Claude desktop app.** Use your personal connector settings. Open https://claude.ai/customize/connectors/yours, select the connector, and look for **Interactive tools** under **Tool permissions**. Here you can select **Blocked** once for the entire group, or pick out a single tool.

**Only you, on a phone.** Claude for iOS and Android offers the same **Blocked** choice for each tool: select **+** in the message box, then **Connectors**, then the connector. These apps have no **Interactive tools** group, so you need the tool names from the web beforehand.

**Everyone in the organization.** This option exists on Team and Enterprise plans and belongs to an Owner. Choose it when the block must hold for all members, since it applies to everyone in the organization who uses the connector and no individual user can override it. The Owner works in two places:

1. In their own connectors list, https://claude.ai/customize/connectors/yours, they open the connector and note the tools under **Interactive tools**.
2. In **Organization settings > Connectors**, https://claude.ai/admin-settings/connectors, they select the connector and find **Tool permission restrictions** or **Tool permissions**. If tabs appear, the setting is under **Tools** or **Configuration**. They then select **Blocked** for each interactive tool noted in step 1.